An architect at a design studio tries to sign in to the firm's project tool in Claude Desktop, but no sign-in window ever opens. The app says "Connection to server failed. You can try again." On Claude Desktop 5.1231.0 or later, the message can instead read "Couldn't connect to {server}. Try again later. If it keeps failing, ask your IT admin whether a firewall or proxy is blocking MCP traffic.", with the server's name filled in.

The studio's administrator opens `main.log` in the logs directory on the architect's device and finds an HTML block page from the office network. That combination means a firewall or secure web gateway blocked the request to the managed MCP server before sign-in started. The administrator sends the block page to the network team and asks them to allow MCP traffic to the server's host. Afterward, the architect signs in to the server again.